**Path prefixes field in Claude Tag**

Path prefixes is an optional field that the Claude Code 2.1.290 release (October 5, 2026) added to Claude Tag. It appears when creating a custom connection in an access bundle. Filling it in lets the connection's allow rule cover only the given paths instead of the whole host.